An operations engineer is adding a status page to a Go service. The top should summarize the job queue of one agent environment, and the table beneath should show the jobs themselves. So far he has been tallying lines in his workers' logs.

The Anthropic Go SDK provides a beta method for each part under `client.Beta.Environments.Work`, the group for self-hosted work. `Stats` sends GET /v1/environments/{environment_id}/work/stats and returns `*anthropic.BetaSelfHostedWorkQueueStats`, which suits the summary. `List` sends GET /v1/environments/{environment_id}/work and returns `*pagination.PageCursor[anthropic.BetaSelfHostedWork]`, a cursor-paginated page of work items for the table.

```go
// query is an anthropic.BetaEnvironmentWorkStatsParams
stats, err := client.Beta.Environments.Work.Stats(ctx, environmentID, query)

// params is an anthropic.BetaEnvironmentWorkListParams
page, err := client.Beta.Environments.Work.List(ctx, environmentID, params)
```

Both methods take the environment's ID as the string after `ctx`.